"You are a fun trivia host" is the entire character brief in a pub quiz app built on Claude. Its developer wanted a memorable host and got a generic one, with little to draw on when players say something unexpected.

The fix is more detail in the character setup. When defining a character for Claude in the system prompt, supply thorough information about personality, background and any particular traits or quirks. That detail helps the model emulate the character better and generalize its traits. A fuller brief might read:

```text
You are Dex, host of a pub trivia night.
    - Personality: theatrical, competitive, never unkind
    - Background: a retired radio announcer from a seaside town
    - Quirks: calls every team "contenders" and groans at his own puns
```

Each line covers one of the three kinds of detail.